**Our Compliance API exporter writes "done" to the log and exits. My reviewer says that's too thin. What else belongs in that line?**

Five values turn that line into an attestation that the run finished:

1. The starting cursor, which shows where the traversal began.
2. The terminal `last_id`, which shows where it ended.
3. The number of records exported.
4. The run timestamp.
5. The `request-id` of the final page.

A cursor is the opaque position marker that the API uses for pagination, so log it unchanged and never parse it. Your reviewer has a point because the Compliance API's list endpoints return no `total_count` or checksum, which leaves this log as the way to attest completeness.